**Can I request a whole quarter in one call, the way the old Usage and Cost API let me?**

No. The legacy API accepted any date range and paged forward bucket by bucket, but the Usage and Cost Analytics API (beta) sets these bounds:

- `starting_at` can't be earlier than January 1, 2026, and must fall within the last 456 days.
- One request spans 31 days at most.
- With `time_bucket_width=1m` (per-minute buckets), the maximum span shrinks to 24 hours.
- `ending_at` is mandatory whenever you set `time_bucket_width`.

For anything longer, break the period into several requests. A quarter can be three calls, one per calendar month, since no month exceeds 31 days. `ending_at` is exclusive, so one request's end can be the next one's `starting_at`.